An IT administrator at an architecture firm keeps getting the same complaint: the app closes unexpectedly on a handful of designers' machines. He plans to open a case with Anthropic and wants the support engineer to be able to locate his firm's crash reports among everyone else's.

Claude Desktop on third-party (3P) has a setting for this. Its essential telemetry, meaning crash reports, error stack traces, and performance timings, is tagged with an organization ID. The administrator sets the `deploymentOrganizationUuid` key in the deployment's configuration, and Anthropic support can then find the issues that he reports.

The setting is useful while essential telemetry is flowing. If `disableEssentialTelemetry` is `true`, Anthropic receives no crash or error reports from the fleet, and his team has to gather application logs from the affected machines and send them to Anthropic directly.